**OneSignal plugin: supported project types**

The OneSignal plugin for Claude Code, which onboards a developer's own app onto OneSignal, supports ten kinds of project. They are web, iOS, Android, React Native, Expo, Flutter, Cordova, Ionic, Capacitor and Unity. The plugin detects the platform when Claude is pointed at the project, and it then installs and initializes the OneSignal SDK there.